# Cleanup checklist: the managed profile after a Claude Desktop fleet joins the Enterprise Admin Console

Devices that have moved to the console can still carry their managed profile, the configuration deployed as a macOS profile, Windows registry policy, or Linux settings file. Work through these items for each profile.

- [ ] **Delete the inference provider and bootstrap keys.** While they remain, the account menu and the sign-in screen let users return to the profile's configuration. **Require this organization in Claude Desktop** is no substitute, because it leaves the profile in the **Which organization do you want to work in?** question.
- [ ] **Keep the network proxy keys if devices need a proxy.** The console can't set them.
- [ ] **Look at what is left.** If only app-behavior keys remain, the console's settings apply on the device, apart from the keys that Claude Desktop reads from the profile alone.
- [ ] **Check `isLocalDevMcpEnabled`.** If the profile still sets it to `false`, compare two lists: the local (stdio) servers in the console's managed MCP servers, and the local (stdio) servers in the profile's own `managedMcpServers`. A console server starts only when the profile has one with the same name, and it starts with the profile's command, arguments, and environment.
- [ ] **Move the block on user-added servers to the console.** That same `false` value doesn't stop local MCP servers that users add once the device is on the console's configuration. Open the console's **Connectors** page and turn off **Allow local MCP servers**.